A science journalist named Tomás is on deadline for a story about sleep and memory. He has no time to learn the search syntax of several academic databases, and he needs studies that he can cite.

The Consensus connector for Claude accepts a research question in plain language, so Tomás can simply type, "Does sleep improve memory in older adults?" According to its Claude marketplace listing, Consensus then searches more than 400 million academic papers drawn from three places: Semantic Scholar, OpenAlex, and PubMed. It returns the most relevant studies. The listing gives the purpose as letting answers cite the research behind them, which means Tomás can see which papers support an answer before he quotes it in his story.